**What one call to the Security posture endpoint reads, and what it leaves behind**

Claude's Compliance API reports on most of an organization's security controls at `GET /v1/compliance/organizations/{organization_id}/security_posture`. A control is one item being checked, such as single sign-on or directory sync. The caller needs a Compliance Access Key that covers the organization and holds the `read:compliance_org_data` or `read:org_audit` scope.

The call itself triggers the evaluation. Every control is evaluated when the request arrives, and the response's `evaluated_at` field carries that moment, for example `"2027-02-09T09:00:02.417305Z"`. Fresh evaluation has one limit: a change made within the last few minutes might not show yet. A recent `evaluated_at` therefore says when the controls were checked, without promising that the newest edits are included.

Two things stay untouched by a call. No result is stored, so a second request starts over and evaluates all the controls again. No attestation is ended either: the Security posture attestations that appear in each entry's `attestation` field are never closed by reading them, however often the endpoint is called.

One thing is left behind, and that is an audit record. A request made with a key for the parent organization, or with a key for a single organization on Claude Enterprise, records one `compliance_api_accessed` activity. The request has to pass the key, scope, and version checks and carry no query parameter. Once those conditions are met, the outcome makes no difference: a failed request is recorded just as a successful one is.